**Q: Is "structured outputs" another tool I have to add to my `tools` array in the Claude API? I just want JSON that my parser won't choke on.**

No, it isn't a separate tool. Structured outputs enhance the Messages API itself: they apply to the format of Claude's response, to the validation of tool parameters, or to both. You supply a JSON schema, and Claude's output is held to that schema. The result is that a response that finishes normally is valid and parseable.

Note the words "finishes normally." A response that ends with `stop_reason: "refusal"` may not match your schema, and one that ends with `stop_reason: "max_tokens"` may be incomplete, so check `stop_reason` before you parse.